A prototype for a car-rental help desk worked well on the Claude API: the developer uploaded the rental terms once and pointed every customer question at the stored copy by its ID. Now the company plans to run the production version through Google Vertex AI, and the developer expects to move the code over unchanged.

The prototype relies on the Claude Files API, the feature that stores an uploaded file so that Messages API requests can reference it by `file_id`. The Files API is not available on Google Vertex AI, and it is not available on Amazon Bedrock either, so switching to that platform would not help.

The upload step and the `file_id` references cannot carry over to either platform. The team has to settle this before the move: keep the help desk on the Claude API, or redesign it without the Files API.